The `/imessage:configure` skill in the iMessage plugin for Claude Code instructs Claude on what its access report should contain. Claude is told to show the DM (direct message) policy with a one-line explanation of its meaning, then the number of allowed senders along with their handles. Pending pairings are listed with a count and any codes, but only when the policy is `pairing`. The report is to end with a concrete next step chosen from the current state.